**Q: I'm partway through setting up Anthropic's commercial-legal plugin and it's asking about my "practice setting" before we've even talked contracts. Why does it care, and what are my choices?**

The cold-start-interview skill of the Commercial Counsel plugin (anthropics/claude-for-legal) asks this once, early, so that the escalation questions in Part 3 of the interview branch correctly. You can choose solo or small firm with no hierarchy, midsize or large firm, in-house, or government, legal aid or clinic. You can also say that your practice fits none of these. Your answer goes into the practice profile, the file the interview writes about how your team works, on a `**Practice setting:**` line in the `## Who we are` section.